**Q: I'm new to Claude Code. I assumed that when a session fills up its context window, the session just ends and I have to start over. Is that what happens?**

No. The context window, meaning everything the model can see at once, is a hard cutoff, but Claude Code handles the limit through compaction. As a session approaches the end of the window, the task you have been working on is automatically summarized into a smaller description, and the model carries on with the work in a new context window.

Anthropic's April 2026 guide to Claude Code session management adds that compaction need not wait for the limit. You can trigger it yourself, which in Claude Code is done with the `/compact` command.